"Building with Claude in Europe: Agent Fundamentals," an on-demand webinar from Anthropic and Mesh-AI, lists conceptual questions about AI agents among the things viewers will learn. One is the difference between workflows and agents. Another is the philosophical foundations of "agency." The webinar also takes up what makes truly agentic systems distinct from traditional automation.